The 15-day wait in the Compliance API's daily Security posture check applies to two decision-table rows. Row 10 is a response showing an `attestation` when no activity is stored for the control or all stored ones predate `attested_at`. Row 11 is `status` `failed` with a `null` `current_value` while your store lacks an attestation as `control_failed`. Read the Activity Feed again, then store and flag a placeholder (a stand-in for the missing activity) only if 15 days, the reach of the daily re-read, bring nothing. Your first run for an organization is the exception: store the placeholder immediately, without review.